To connect an MCP tool with the interface that belongs to it, a server places a reference to the `ui://` resource in the tool's metadata. The link between tool and predeclared UI resource therefore travels as metadata. SEP-1865, created 2025-11-21 and preserved as a record of the accepted design, calls this part of the MCP Apps extension Resource Discovery.